`git commit -a` can record deletions you never intended when it runs in Claude Code's Bash sandbox on Linux or WSL2. This happens when the Git repository tracks files in a hidden folder, meaning one that the sandbox conceals from sandboxed commands. Sandboxed `git` shows those files as deleted, and `git commit -a` can commit that deletion.